A script that only looks at Claude Enterprise members' spend limits makes `GET` calls, and those are authorized by the `read:spend_limits` scope. Setting or clearing an override, or approving or denying an increase request, uses `POST` or `DELETE`, which calls for `write:spend_limits`. Both scopes belong on an Enterprise Admin API key, the credential that the Spend Limits API demands. A developer gets one from the primary owner, who makes it in claude.ai and picks its scopes.